**When do I put `me` in a Zoom API path, and when do I need a real user ID?**

It depends on the OAuth app type. The `me` keyword stands in for a `userId` in Zoom REST API paths, and the `build-zoom-rest-api-app` skill in the partner-built Zoom plugin for Claude gives three rules:

- User-level OAuth apps must use `me` instead of a `userId`. Otherwise they get an invalid token error.
- Server-to-Server OAuth apps must not use `me`, and have to provide the actual `userId` or email.
- Account-level OAuth apps can use either `me` or `userId`.

A Server-to-Server app that creates a meeting therefore posts to `https://api.zoom.us/v2/users/HOST_USER_ID/meetings`, with the host's explicit user ID or email in place of `HOST_USER_ID`.